Failing messages or blocked safe actions in Claude Desktop on 3P can trace back to a gateway that alters or drops certain fields. On the way out, the `anthropic-beta` value and the `safeguards` session details have to pass through as sent; on the way back, so do `safeguard_results` and tool-use IDs. Without the built-in check of risky actions, losing a result can stop a safe action. The remedy for failing messages is to have users restart after switching off two settings: Allow Auto mode and Server-side Auto mode checks, whose key is `inferenceGatewayAutoModeServerChecks`.